**What Claude Tag credential and rule events never contain**

Claude Tag's credential events (`ccr_agent_proxy_credential_` names) and rule events (`ccr_agent_proxy_rule_` names) record Activity Feed entries for changes to a Bundle's credentials and proxy rules. A proxy rule is either a domain entry or the hosts and paths that get a Bundle credential. None of these events holds a secret, and none holds the text of a path prefix or path pattern. The Claude Tag API is in beta and available to Claude Enterprise organizations only.